**Q: S&P Global `earnings-preview-single`, Phase 6. Which files get read back?**

Ten of them, all stored in `/tmp/earnings-preview/` and read with bash `cat` commands. Phase 6 is the skill's mandatory verification and calculation step, which runs before the HTML report is generated. The skill, from the S&P Global plugin in Anthropic's financial-services repository, lists these files:

1. `company-info.txt`
2. `transcript-extracts.txt`
3. `financials.csv`
4. `segments.csv`
5. `prices.csv`
6. `peer-eps.csv`
7. `peer-market-caps.csv`
8. `consensus-eps.csv`
9. `kensho-findings.txt`
10. `earnings-dates.csv`

`calculations.csv` is not on this list, because Claude writes it at the end of Phase 6 from the raw data in these files.